Screenshots are how a shipping-container leasing company tracks Claude's Slack setup. An engineer captures each settings screen monthly and drops the images in a shared folder, where nobody can compare them. Everything else the team runs is already defined in Terraform and stored in Git.

Claude Tag, Claude working as a teammate in Slack, can be handled the same way through the Claude Tag API, a beta for Claude Enterprise organizations only. The API suits teams that:

- keep Claude Tag configuration in version control
- manage Claude Tag with Terraform
- audit Claude Tag settings
- turn Claude on only in approved channels
- want a script to give a channel its tools

An audit through the API replaces the screenshots, and versioned configuration gives the team a history it can diff. Every request needs the `experimental-claude-tag-2026-10-21` beta header.